Two steps in using your own encryption key on Claude Platform can't be reversed: attaching the key to a workspace and deleting the key. An attached key also turns off some platform features. For these reasons Anthropic recommends checking three things ahead of time: which features get turned off, which data the key encrypts, and what happens on revoking or disabling it. These cautions apply to a customer-managed key (CMEK), which you hold in your own key management service.